**I assumed custom tool results in Claude Managed Agents are matched by tool name. With parallel threads calling the same tool, how does that not get mixed up?**

The name plays no part in the reply. In Claude Managed Agents (beta), a `user.custom_tool_result` event points at one specific call through `custom_tool_use_id`, which you set to the `id` of the `agent.custom_tool_use` event that requested the tool. The tool's output travels in `content`, as a list with a text block. In TypeScript, where `event` is the tool call and `result` is the tool's output as text:

```typescript
await client.beta.sessions.events.send(session.id, {
  events: [{
    type: "user.custom_tool_result",
    custom_tool_use_id: event.id,
    content: [{ type: "text", text: result }],
  }],
});
```

When following workflow runs, send this for calls whose `evaluated_permission` is `"allow"`. The server can refuse it with a 400 once it has archived the call's thread.